Until July 28, 2025, Claude's text editor tool had no `max_characters` setting for truncating views of large files. The release on that date added it as an option, fixed some issues, and left everything else as it was in `text_editor_20250429`. Earlier versions do not accept the parameter, so the request has to use `text_editor_20250728` or later, as in this Python SDK call:

```python
client = anthropic.Anthropic()

response = client.messages.create(
    model="claude-opus-5-6",
    max_tokens=1024,
    tools=[
        {
            "type": "text_editor_20250728",
            "name": "str_replace_based_edit_tool",
            "max_characters": 10000,
        }
    ],
    messages=[
        {"role": "user", "content": "Check utils/helpers.py for performance issues."}
    ],
)
```